**On-call runbook: budget pauses in our Claude Managed Agents sessions**

**Background.** Our sessions use the optional budget feature of Claude Managed Agents (beta header `managed-agents-2026-04-01`). It is a hard ceiling fixed at creation. The platform prices the session continuously at public list rates, calls the total its list cost, and stops sending new model requests when the total reaches the budget. The Python SDK call that sets our $1.25 cap is:

```python
session = client.beta.sessions.create(
    agent=agent.id,
    environment_id=environment.id,
    budget={
        "type": "limit",
        "max_list_cost": {"amount": "125", "currency": "USD"},
    },
)
```

**Step 1: confirm the cap.** Read `session.budget.max_list_cost.amount`. The value is in US cents.

**Step 2: confirm the pause.** On the event stream, look for `session.thread_status_idle` events with `budget_reached` as threads pause, then a `session.usage` event carrying cumulative usage and list cost, and right after it `session.status_idle` with `stop_reason` `budget_reached`.

**Step 3: check workflow runs.** Every open run that was not yet idle also emits `workflow_run.status_idle`.

**Step 4: allow for async tools.** In a session that uses them, an idle event with `requires_action` can appear first. Send the confirmation or tool result that it is waiting for. The session can then show `running` with no model request before it goes idle with `budget_reached`, so wait for that last event before closing the check.

**Step 5: resume if approved.** Update the session to change or remove the budget. A new cap must be strictly greater than the list cost already consumed, or the update returns a 400 error.